At a weekend hackathon, Aisha's team demos a Zoom chat helper. The user approves access, the browser lands back on their page without an error, and yet the interface still acts as if nobody signed in.

The Zoom plugin's Team Chat OAuth troubleshooting guide, from the partner-built zoom-plugin in Anthropic's knowledge-work-plugins repository, addresses a callback that succeeds while the app still has no token. The callback route is the page Zoom returns the user to, and reaching it does not by itself produce a token. The guide says to verify three things:

- The callback route actually exchanges `code` server-side.
- `state` is validated and not expired.
- The token is persisted where the UI expects it: a session, a database, or local storage for a demo.

Aisha traces her route through each check, ending by comparing where the token is saved with where her interface reads it.